**Q: My Claude Code project has API conventions that only matter for files under `src/api`. Can I keep them from loading when I'm working on everything else?**

Yes. Put them in a path-scoped rule. A rule is a markdown file of instructions in your project's `.claude/rules/` directory. To scope one, add YAML frontmatter between `---` markers at the top of the file, with a `paths` field listing glob patterns:

```markdown
---
paths:
  - "src/api/**/*.ts"
---

# API Development Rules

- All API endpoints must include input validation
- Use the standard error response format
```

With that header, the rule applies only when Claude is working with files that match the patterns, here `.ts` files under `src/api/`. A rule that has no `paths` field loads at launch instead.